**`role` `control` and `content_unavailable` in remote session transcripts**

Entries with `role` `control` in a Compliance API remote session transcript hold permission requests and the answers to them. An `assistant` entry with `content_unavailable` true can stand for tool calls that were withheld. The record has limits: calls and approvals can be incomplete, and neither an `allow` nor a tool result proves that a call ran. These entries come from the Retrieve remote session messages endpoint.